**A holiday voice for one afternoon**

Care cards at a florist's online shop are written by a Claude assistant with a calm, practical prompt. For one festive batch the owner wants a playful tone, and the developer wonders where that change belongs.

In Claude Managed Agents, the regular settings live on the agent object, through `model`, `system` (the system prompt) and `tools`:

```python
import anthropic

client = anthropic.Anthropic()

agent = client.beta.agents.create(
    name="Care Card Writer",
    model="claude-opus-5-6",
    system="You write calm, practical flower care cards.",
    tools=[
        {
            "type": "agent_toolset_20260401",
            "default_config": {"enabled": True, "permission_policy": {"type": "auto"}},
            "configs": [
                {"name": "web_fetch", "enabled": False},
                {"name": "web_search", "enabled": False},
            ],
        },
    ],
)
```

A session, one run of that agent, can use different values. When calling `client.beta.sessions.create` in the Python SDK, the developer passes the `agent_with_overrides` form of the `agent` parameter. The overrides hold for that session only, so the next ordinary run gets the calm prompt again. The agent must already exist either way.